The Autonomous Coding Agent Demo from Anthropic's claude-quickstarts repository leaves five named files and the generated application code in the project directory after it runs. Among them, `feature_list.json` holds the test cases and serves as the source of truth, while `app_spec.txt` is a copy of the application specification.

```
my_project/
├── feature_list.json         # Test cases (source of truth)
├── app_spec.txt              # Copied specification
├── init.sh                   # Environment setup script
├── claude-progress.txt       # Session progress notes
├── .claude_settings.json     # Security settings
└── [application files]       # Generated application code
```